`CONNECTORS.md` is a file in Anthropic's Customer Support plugin that serves three purposes: explaining unfamiliar placeholders, letting the user check which tools are connected, and listing alternative tools in each category. The plugin's README points to it while recommending that users connect their support platform, knowledge base and communication tools for the best experience. Without those connections, the user provides customer context manually.